# Inventory walkthrough: sorting five tools by who executes them

A note-taking agent built on the Claude API declares five tools: web search, memory, bash, the text editor, and a user-defined tool that queries the team's ticket database. All five go in one place, the request's `tools` array. Anthropic-provided tools have no separate field and sit alongside the ones you define.

Sorting the list means asking where each call runs. A **server tool** runs on Anthropic's infrastructure. A **client tool** has a schema that Anthropic defines, but your application carries out the work.

| Tool in the agent | `type` | Runs on | Beta header |
| --- | --- | --- | --- |
| Web search | for example `web_search_20260318` | Anthropic's infrastructure | None |
| Memory | `memory_20250818` | Your application | None |
| Bash | `bash_20250124` | Your application | None |
| Text editor | depends on the model | Your application | None |

The text editor row needs a decision. Its versions follow the target model, not a feature set: `text_editor_20250728` serves Claude 4 and later models, and `text_editor_20250124` serves earlier ones. Memory and bash need no such choice, because each has one listed `type` string.

When the agent grows, the same split applies. The other server tools are web fetch, code execution, advisor, tool search and the MCP connector, so adding one of those leaves execution to Anthropic. The other client tools are computer use, browser use and wait, and for those the application handles execution. Wait is declared as `wait_20261101`, needs no beta header, and is part of the async tools feature.